The `tres-export-3rd-party-contacts` skill in the TRES Finance plugin for Claude Code defines when it should trigger. It applies when a user wants to export, list or identify 3rd-party addresses, counterparties or external addresses from their transactions, even if the user never says "contacts". It also applies to requests to prepare a contacts import file, find unknown addresses or build an address book from transaction history. The skill should not trigger for viewing existing contacts or searching the address book; it exists only to extract new 3rd-party addresses from transaction data.